**Are there ready-made scripts for Claude apps gateway on Google Cloud?**

*I'd rather not type every `gcloud` command by hand. Has anyone automated deploying Claude apps gateway on Google Cloud?*

Yes. The `anthropics/claude-code` GitHub repository has reference assets in `examples/gateway/gcp` that automate the Cloud Run track:

- `setup.sh` is an idempotent `gcloud` provisioner covering the full Cloud Run path, from enabling APIs through the first deploy.
- `terraform/` holds the same deployment as infrastructure-as-code, for a greenfield deploy.
- `gateway.yaml.example` is a sample gateway config, and a `Dockerfile` builds the distroless runtime image.

If you're on GKE, the automation doesn't cover your track, but the config example and the `Dockerfile` apply to both Cloud Run and GKE. All of these are working examples rather than a supported production artifact, so review and adapt them to your environment.